Dark themes, system fonts, invented styling or color schemes, HTML created from scratch and a changed sidebar structure are all on the list of things Claude should avoid when building a generative art viewer. What it should keep instead is the template's Anthropic branding, meaning Poppins/Lora fonts, light colors and a gradient backdrop. The sidebar runs from Seed to Parameters, then Colors if that section is used, then Actions. These rules protect `templates/viewer.html` in algorithmic-art, a skill in Anthropic's anthropics/skills repository.